During a live match, a sports-statistics agent makes many lookups, clears old lookup results to stay compact, and drops its "live score" tool at the final whistle. Requests go through LiteLLM, and the web client gives up if no text appears quickly.

Each habit maps to a step for moving Messages API code to Claude Sonnet 5.6, from any starting Sonnet or Haiku model:

* **Clearing results:** Agents that clear tool results get tested on the new model.
* **Dropping a tool:** Removing tools mid-conversation is done with `tool_removal` blocks.
* **Waiting:** The app shows progress and avoids timeouts. This applies to code that streams thinking summaries, uses LiteLLM, or has a client that waits for text, and this app meets two of those conditions.

If server-side fallback (beta) is on, the fallback model must accept the request. Claude Sonnet 5 doesn't accept mid-conversation tool changes.